`{ kind: "human" }` is the `origin` value for direct input from the end user in the TypeScript Agent SDK's `SDKMessageOrigin` type. An application that forwards what the user typed as a user message should set it on that message.

```typescript
origin: { kind: "human" }
```

Leaving it off doesn't change who Claude thinks is speaking, since Claude still reads the message as the user's. However, checks that require a human-typed prompt don't accept the message, and the `ultracode` workflow keyword is one such check.